To add text messaging to a session, the Zoom plugin's Video SDK for Web reference describes a message to all participants as `chatClient.send(text)` and a private one as `chatClient.sendToUser(userId, text)`. Readiness is announced by `chat-on`, and received messages are read like this:

```javascript
chatClient.on('chat-on-message', (payload) => {
  const { message, sender, timestamp } = payload;
  console.log(`${sender.name}: ${message}`);
});
```

The `chatClient` object behind these calls and events is obtained from `client.getChatClient()`.